A university IT developer creates several small-group rooms for a seminar, tries to open them, and gets the number 6 back. Later, a different test produces 100. She wants to know what each one tells her.

In the Zoom Windows Meeting SDK, breakout room error code 6 is `BOControllerError_NO_ONE_HAS_BEEN_ASSIGNED`. It means the breakout rooms cannot start because no users are assigned. Creating rooms is not enough, so she needs to assign someone first. The Creator role's interface, `IBOCreator`, preassigns a user before rooms start, and the Admin role's interface, `IBOAdmin`, then starts them:

```cpp
creator->AssignUserToBO(userId, roomId);
if (admin->CanStartBO()) {
    admin->StartBO();
}
```

Code 100 is `BOControllerError_UNKNOWN`. Its description is simply "Unknown error", so unlike code 6 it names no specific cause.